**Where do post-tool instructions go?**

*Claude flags my tool result as prompt injection. I still need to tell it what to do with the data. Where?*

Send the instructions in a `user` turn after the `tool_result` block. On the Claude API, `tool_result` is the block that carries a tool's output, and Claude is trained to view instructions inside it as potentially untrusted content from a third party.

The fix has two halves. First, strip your directions from the result so that it holds just the data. Second, state those directions separately, after the result. For a weather tool, the `tool_result` would contain the forecast alone, and a request such as "Answer in one sentence" would go in the `user` turn following the block. On supported models, a mid-conversation system message is another option.